**Tunnels API: research preview status**

Anthropic's Tunnels API is in research preview. Two conditions come with that status. First, the API requires an `anthropic-beta` header carrying the value `mcp-tunnels-2026-06-22`. Second, the API may change without a deprecation period, so its current behavior can be altered with no advance phase-out window. Both conditions apply to the operations for tunnel certificates: creating, getting, listing and archiving them.

```http
anthropic-beta: mcp-tunnels-2026-06-22
```